An astronomy club's archive project has Claude write explanations for 90,000 observation logs. One volunteer wants to grab the output from a browser. The developer wants it on a small server, where an earlier attempt to load everything at once ran out of memory.

Output from the Message Batches API is reachable by two routes. The Message Batch has a `results_url` property where the results can be downloaded. They are also available in the Console, provided the organization's permissions allow it, so the volunteer's access depends on that setting.

Results can be large, which is why streaming them back is the recommended approach over a single full download. The Python SDK streams in chunks and yields one result at a time:

```python
import anthropic

client = anthropic.Anthropic()
for result in client.messages.batches.results("msgbatch_01HkcTjaV5uDC8jWR4ZsDV8d"):
    print(result.custom_id)
```